**Q: `claude plugin validate` now warns about the top-level `themes` key in my plugin manifest. My understanding is the plugin still works and this is only a nudge to move it. Is that so?**

Your reading is right. As of Claude Code 2.1.129, plugin manifests should declare `themes` and `monitors` under the `experimental` key:

```
"experimental": { ... }
```

Top-level declarations of either one still work, so the warning doesn't mean your theme has stopped loading. What changed is the expected location: `claude plugin validate` warns when it finds `themes` or `monitors` at the top level. Moving both declarations inside `"experimental": { ... }` puts the manifest in the recommended form.